A backend developer at a small logistics company runs her own database server and wants Claude to work with the data in it. She already has the address and credentials her applications use to reach the database, and she wants to know whether she can hand those over to a tool built for Claude.

The MongoDB (Self-Managed MCP) plugin is made for this. It is listed in the Claude marketplace at claude.com/marketplace/plugins/mongodb-self-managed-mcp, and it connects to any MongoDB deployment through a self-managed MongoDB MCP Server. The link to the database is made with the user's own connection string, the string that identifies the deployment to connect to. The developer opens the listing, selects "Add to Claude", and supplies her connection string so the self-managed MongoDB MCP Server can reach her deployment.